A warehouse assistant built on Claude Opus 5.6 proposes stock transfers through tool calls. When a response came back with broken JSON, the developer wrote a repair routine that closes dangling braces and runs whatever calls it finds.

That routine is unsafe for one kind of response. The assistant uses structured outputs on the Claude API, which hold responses or tool inputs to a JSON schema. On Claude Opus 5.6 and Claude Sonnet 5.6, output that never matches the schema returns a 200 with `stop_reason: "schema_enforcement_failed"`. Such a response must be discarded whole, for three reasons:

- Its `content` can be empty.
- Its JSON can be cut short.
- Any tool calls in it must not run.

The developer should check for this stop reason before any parsing, drop the response, and leave the proposed transfers unexecuted.